The constructor of `ConversationManager`, a helper class that you define on top of the Anthropic Python SDK, sets up everything a multi-turn Claude chat needs. It takes `client: anthropic.Anthropic`, `model: str` and an optional system prompt, `system: str = None`. It also creates an empty list, `self.messages = []`, where the history accumulates so that it can be resent to the stateless Claude Messages API.

```python
import anthropic

class ConversationManager:
    def __init__(self, client: anthropic.Anthropic, model: str, system: str = None):
        self.client = client
        self.model = model
        self.system = system
        self.messages = []
```